A developer at a market research firm saves only the headline and link of each web page that Claude found, then wonders how to put those findings back into the conversation history. The Claude API's beta Messages endpoint represents them as a `web_search_tool_result` block. Its `tool_use_id` matches `^srvtoolu_[a-zA-Z0-9_]+$`, and its `content` takes one of two forms: an error object, or an array of `web_search_result` items. Each item has `encrypted_content`, `title` and `url`, and `page_age` is the only optional one. His storage therefore needs to keep `encrypted_content` too, and his code has to check which form of `content` it holds.

```json
{
  "type": "web_search_tool_result",
  "tool_use_id": "srvtoolu_abc123",
  "content": [
    {
      "type": "web_search_result",
      "encrypted_content": "...",
      "title": "Coffee market overview",
      "url": "https://example.com/coffee"
    }
  ]
}
```